A museum's audio-tour agent gets used in bursts, with three quiet weeks between exhibitions, and the developer wants the scripts to still be on disk next time. The stack is self-hosted Claude Managed Agents on Docker Compose.

The setting to change is `CMA_SANDBOX_WORKSPACE_KEEP` in `.env`. It defines the idle limit for a session's `/workspace` volume, the storage for that session's files, and it defaults to 7 days. A three-week gap exceeds the default.

Pausing the agent over the gap is no substitute, because idle time can keep counting during a pause. Checks run hourly or at a restart, and the first one after the unpause can delete any volume past the limit. If a paused agent's sessions are already overdue, an administrator resets their idle time at `paused`, just before unpausing, with update session requests that change nothing.